`what-if-the-stress-tester-built-this` is the one skill included in "What If the Stress-Tester Built This," a plugin in the Claude marketplace by Lex from SigmaStudioz. Its description says to use it for pre-launch reviews of a particular kind of change: one that can repeat an irreversible action during an outage.